Fine-grained tool streaming stopped requiring a beta header on February 5, 2026. A beta header is a request header that opts a request in to a beta feature, and Anthropic removed that requirement for fine-grained tool streaming without exceptions. The change covered every Claude model and every platform, so no model or platform has needed the header for this feature since that date.